**Two administrators talk through a departure**

Dana and Luis run self-hosted Claude Managed Agents. A colleague who had both a sign-in and the server API key has just left.

**Luis:** His role is gone and I replaced the server API key. Are his scheduled deployments dead now?

**Dana:** Neither step stops them. Those are the agents he set to run on a timer, and the ones made with his sign-in keep opening sessions in his name. The ones made with the server key survive a key replacement, and they run with an administrator's access.

**Luis:** How do I find his?

**Dana:** Get his subject from the identity provider. That's the `sub` claim, unless we set `subject_claim` to something else. Percent-encode it for the `created_by_ids[]` query parameter. If it were `idp|4821`, you'd send this:

```
created_by_ids[]=idp%7C4821
```

**Luis:** And archive whatever comes back?

**Dana:** Check first that each result names him as creator. The request must carry both betas, `managed-agents-2026-04-01` and `self-hosted-2026-12-01`, or the server returns everyone's deployments. After checking, archive each one that he created.

**Luis:** What about the key?

**Dana:** List again with `server` as the subject, and review those, since he could have created some that way:

```
created_by_ids[]=server
```

**Luis:** Is archiving final?

**Dana:** Unless we restore a backup taken before today. A restore undoes the pauses and archives that came after it, so his schedules could restart. If we ever restore, we pause the restored schedules before starting any server.